**Existing stop handlers need a second look**

Handlers written from the standard steps for tools, message threads, Message Batches or SDK helpers are superseded for a given stop once a Claude API request can be resumed: the resumption rules replace those steps. The feature that triggers this is Resumable Messages, with beta header `resumption-2026-10-08`. Being a beta, it falls under the Beta Services section of the Service Specific Terms as well as the customer's agreement with Anthropic, for example the Commercial Terms of Service.